Sketching on a whiteboard, the team behind a restaurant shift-scheduling assistant wants to know how many kinds of request it needs if the Claude API remembers each manager's chat. With message threads, a beta Messages API feature (header `message-threads-2026-08-12` on all requests), there are three.

Create opens the thread with the full `messages`, `system` and `tools`, plus:

```json
"thread": {"type": "create"}
```

Continue sends only the messages since the previous response, leaves out `system` and `tools`, and adds:

```json
"thread": {"type": "continue", "previous_message_id": "<previous response id>"}
```

Replay is the recovery step. Threads are best-effort, and when the API can't continue one it returns a 404 with the error code `thread_not_found`. The app then sends the whole conversation from its own copy as a new create request, `system` and `tools` included, and continues from that response's `id`. Replay can therefore reuse the create code.